**I'm building a status panel with one row per agent in a Claude Managed Agents session. Would I need a connection per agent to keep the rows current?**

One connection is enough. The session-level stream at `/v1/sessions/{session_id}/events/stream`, called the primary thread in Claude Managed Agents (beta), carries four lifecycle events for the session's threads:

- `session.thread_created`: a thread now exists. Take `session_thread_id` and `agent_name` from it to add the row.
- `session.thread_status_running`: the thread started activity.
- `session.thread_status_idle`: its agent is awaiting input, and `stop_reason` says why it stopped.
- `session.thread_status_terminated`: the thread has ended and takes no further input.

This stream is a condensed view. It shows the start and end of subagents' work and blocking events such as permission requests, but not their full activity.